**Is a case missing here? The Managed Agents loop I inherited never handles `workflow_run.error`, so I figure failed runs stay "open" by mistake.**

Nothing is missing. With dynamic workflows in Claude Managed Agents (beta), `workflow_run.error` is not the end of a run, so the loop has no branch that removes a run on it. Only `workflow_run.status_ended` takes an ID out of the open set, and its `event.result.type` tells you how the run ended. In TypeScript:

```typescript
case "workflow_run.status_ended":
  openRuns.delete(event.workflow_run_id);
  console.log(`Run ${event.workflow_run_id} ended: ${event.result.type}`);
  break;
```

Deleting the ID on an error event would let the set empty while the run is still open, and the loop could then exit before the work is done.